Before approving a deployment, a security engineer named Léon asks a direct question: if the agent prints every variable in its container, which credential does it find, and what could someone do with it?

For the Modal demo in anthropics/claude-quickstarts, the agent finds a narrow one. The agent runs arbitrary bash, so whatever its Modal Sandbox holds, it can read. For that reason the environment key, the credential used to poll the self-hosted environment's work queue, stays in the webhook function in `modal_sandbox_webhook.py`. The Sandbox receives the work item's per-session `secret` and nothing else. The sessions token inside that secret is scoped to that one session, so a leaked token cannot claim another session's work.